An unattended run has nobody to ask when it finds two dashboards carrying an identical fixed title, so it needs a tie-breaker and a way to report its choice. The stored URL on the Open work page settles the tie if there is one. Without it, the most recently updated of the two wins, and the run output names both URLs so a person can see which was used. That is how the Claude for Manufacturing plugin handles duplicate-titled live dashboards, as set out in `shared/live-dashboard.md`.